**Self-test: true or false about Claude API message threads**

Message threads are a beta Messages API feature: a create request stores the conversation, and continue requests send only new messages. The SDK thread helper is an object that builds these requests, created in Python with `client.beta.messages.thread(...)`. Judge each statement before reading the answer.

**1. Threads can be used only through the SDK thread helper.**
False. You can add the `thread` field to each request yourself, with cURL, with the CLI, or with an ordinary SDK request.

**2. When requests are written by hand, the beta header is needed on the create request alone.**
False. `message-threads-2026-08-12` must accompany every request of the thread.

**3. Code that uses the helper has to remove `system` and `tools` after the first turn.**
False. The helper leaves both out of continue requests. It also sends the fixed fields, the ones like `model` and `tool_choice` that must match the create request, again on each turn.

**4. `cache_control={"type": "ephemeral"}` at the top level guarantees caching from the first turn.**
False. It asks for prompt caching on each turn, but nothing is cached until the full conversation, counted together with `system` and `tools`, reaches the minimum cacheable length.

**5. After `stop_reason: "pause_turn"`, the helper resumes when it is called with no messages.**
True. `send()` without messages makes a continue request with an empty `messages` list, and the helper replays the conversation if a 404 error comes back. Go and C# spell the method `Send()`, and Ruby calls it `send_message()`. Other steps apply if the request enables Resumable Messages, which are in beta.